**Double-click in the Claude Messages API's computer toolset: what is the block called, and where does it click?**

The block is `ComputerDoubleClickToolUseBlock`, a tool use block with `name: "double_click"` and `toolset_name: "computer"`. Its input type is `ComputerDoubleClickInput`, which double-clicks the left mouse button at the specified (x, y) pixel coordinate. The `coordinate` field is optional. When it is omitted, the double-click happens at the current cursor position. When it is present, it is an array of two numbers: x pixels from the left edge, then y pixels from the top edge. This input double-clicks 400 pixels from the left and 250 pixels from the top:

```json
{ "coordinate": [400, 250] }
```